**Reading the Windows prompt to pick the Claude Code install command**

A Windows prompt that reads `C:\` with no `PS` in front belongs to CMD, and this line installs Claude Code there:

```batch
curl -fsSL https://claude.ai/install.cmd -o install.cmd && install.cmd && del install.cmd
```

When the prompt reads `PS C:\`, the window is PowerShell and takes a different line:

```powershell
irm https://claude.ai/install.ps1 | iex
```

Both lines perform the native install, the recommended way to set up Claude Code.